**I heard token prices dropped 90% from Claude Haiku 4.5 to Claude Haiku 5.5. So I can cut my agent budget forecast by 90%, right?**

Don't assume that. Token prices fell by *up to* 90%, and a workload's saving can be smaller. On Anthropic's internal set of 79 tasks run as Claude Managed Agents sessions, token cost fell by about 75% between the two models.

Long prompts explain the shortfall. Claude Haiku 5.5 requests with prompts over 100,000 tokens pay higher long-context prices. Only about 5% of its requests in that test were that long, yet they carried 73% of its cost. When forecasting, count how many of your requests cross 100,000 prompt tokens and price those separately.